`client.beta.organization.webhooks` is a beta resource in the Anthropic TypeScript SDK, and its `retrieve`, `update` and `delete` methods work on one organization webhook endpoint at /v1/organizations/webhooks/{webhook_endpoint_id}. `retrieve` (GET) and `update` (POST) return a `BetaOrganizationWebhookEndpoint`. `delete` (DELETE) returns a `BetaDeletedOrganizationWebhookEndpoint`. Every one of them takes `webhookEndpointID` followed by an object of request parameters. In the lines below, `client` is an SDK client.

```ts
await client.beta.organization.webhooks.retrieve(webhookEndpointID, { ...params });
await client.beta.organization.webhooks.update(webhookEndpointID, { ...params });
await client.beta.organization.webhooks.delete(webhookEndpointID, { ...params });
```